Claude Tag, which is Claude working as a taggable colleague in Slack, does its work in the open. The plan, the progress and the result of a task all appear in the Slack thread, where anyone in the channel can read them. One exception applies: when a task used a member's personal connectors, the thread holds the result Claude posted, while the detailed work lives in a session that only that member can open.